A recipe site's backend asks Claude for cooking tips, and the request succeeds. The developer is stuck at the next step, because `response.Content` is not a string and she needs plain words to put on the page.

In the Anthropic C# SDK, `response.Content` holds content blocks, and the words live in the `Text` property of each `TextBlock`. There are two ways to reach them. In both snippets `response` is the result of `client.Messages.Create`. The first unwraps each block through `.Value` and filters by type, which requires `using System.Linq;`:

```csharp
foreach (var text in response.Content.Select(b => b.Value).OfType<TextBlock>())
{
    Console.WriteLine(text.Text);
}
```

The second loops over the blocks and calls `TryPickText`, skipping any block that is not text:

```csharp
foreach (var block in response.Content)
{
    if (!block.TryPickText(out var text)) continue;
    Console.WriteLine(text.Text);
}
```

Either loop prints the tips one text block at a time.